# Discovery before instructions: how Claude learns which Agent Skills it has

Agent Skills in the Claude API come in two kinds. Pre-built Skills are provided by Anthropic and extend Claude with specialized expertise for work such as creating documents, analyzing data and processing files. Custom Skills hold domain-specific expertise that a developer supplies, and the Agent Skills Cookbook contains examples of building them.

A Skill has full instructions, and it also has metadata: a name and a description. These two parts are loaded at different moments, an arrangement called **progressive disclosure**. At startup, Claude loads the metadata and uses it to determine which Skills are available. This first level is discovery only. Claude knows that a Skill exists and has read its description, but the full instructions have not been loaded yet.

Developers can look at the same layer through the Skills API, whose list operation returns each Skill's metadata. In the Python SDK, with `client` created during earlier setup, the `source="anthropic"` argument asks for the Anthropic-managed Skills:

```python
skills = client.skills.list(source="anthropic")

for skill in skills.data:
    print(f"{skill.id}: {skill.display_name}")
```

The loop walks `skills.data` and prints one line per Skill, with the identifier before the colon and the display name after it. Four identifiers appear: `pptx`, `xlsx`, `docx` and `pdf`.

What the call returns corresponds to the first level of progressive disclosure. It answers the question "which Skills are there?" with names and descriptions, which is the question that Claude settles at startup.